**Q: Can I write up my MCP protocol idea and send it straight to formal review on my own?**

Not without a sponsor. A Specification Enhancement Proposal (SEP), the design document used to change the Model Context Protocol (MCP), needs sponsorship before formal review, and that sponsorship comes from either a working group or the Core Maintainer group. Most proposals begin with a working group. Core Maintainer sponsorship is the exception, and it usually applies to proposals that come from the Core Maintainers directly. Compare your idea with the MCP roadmap early as well: a SEP that falls outside the roadmap's priority areas waits in a longer queue and has to clear a higher bar.